**`disableEssentialTelemetry` and `disableNonessentialTelemetry` in Code sessions**

`disableEssentialTelemetry` and `disableNonessentialTelemetry` are Claude Desktop on 3P (third-party) configuration keys that disable Claude Code's crash reporting and usage telemetry to Anthropic in Code sessions, as they do in the Claude tab. The second key has an additional effect. `disableNonessentialTelemetry` also stops automatic plugin updates in local Code sessions, unless a user sets Claude Code's `FORCE_AUTOUPDATE_PLUGINS` variable.